**Is the old cap or the money already spent the number to beat when re-budgeting?**

*I assumed that a Claude Managed Agents session idle at `budget_reached` only accepts an increase over its previous budget, so my admin tool rejects anything smaller. Is that validation right?*

Your tool is comparing against the wrong figure. What matters is the consumed list cost, meaning the cost the session has tracked so far. The new budget may be higher or lower than the old cap, provided it is above that consumed cost. Validate against `list_cost` from the `session.usage` event or the session object's `usage` field, and keep in mind that a budget's amount is in cents, so "500" means $5. When the update is accepted, the paused work resumes automatically. Removing the budget with `"budget": null` also resumes it.